**Picking a model for a brand-new agent on a tight budget**

Amara is a solo founder building an agent that reviews freight invoices through the Claude API. Money is short, so she plans to begin on the cheapest model she can find and upgrade only if it fails.

The Claude Cookbook guide "Cost Optimization on the Claude API" (August 9, 2026) recommends starting on Opus or Fable instead. The aim is to keep a high intelligence ceiling and to pull other cost levers before giving up any of the agent's overall reasoning capability. Model selection is the easiest lever to pull, but it directly limits how intelligent the product can be, so the guide places it last in its checklist. Amara should get the invoice agent working on Opus or Fable, then try prompt caching, input and output token management, agent-loop efficiency and the Batch API before considering a cheaper tier.